`SANDBOX_RUNTIME` figures in a nesting rule that the Anthropic Sandbox Runtime (srt) README gives while describing the top-level `default` option. The rule concerns srt itself running inside any srt sandbox, a situation in which `SANDBOX_RUNTIME` is set and macOS refuses a second profile. The command then runs under the outer sandbox, so only the outer sandbox's rules apply.